Marta runs a small newsletter about personal investing, and her readers keep asking what is happening in cryptocurrency markets. She already drafts her issues in Claude, but she wants current figures in front of her while she writes instead of numbers she copied from somewhere last week.

The CoinGecko connector addresses this. It is listed in the Claude marketplace on claude.com, and its purpose is to bring live crypto market data into Claude. The listing summarizes it as "Live crypto prices, charts, trends, and sector rankings, powered by CoinGecko." The data comes from CoinGecko, so prices, charts, trends and rankings of market sectors become available inside her Claude conversation. To set it up, Marta opens the CoinGecko page in the marketplace and selects "Add to Claude."